The bookkeeper at a six-person design studio reviews every new tool for added charges. A colleague wants to research charities through Claude, and the bookkeeper asks what the nonprofit lookup will add to the monthly bill and whether another subscription is involved.

The Benevity connector adds nothing to the bill. It connects Claude to Benevity's database of nonprofit organizations and is free for all paid Claude plans, which are Pro, Max, Ultra, Team, and Enterprise. No separate Benevity account is needed either. The one condition is the paid Claude plan itself, and since the studio already has Claude Team, its organization owner can add Benevity at no extra cost.